Leadership at Sunita's nonprofit revised the rating definitions over the summer. She swapped the old file for the new one in her `People/perf-cycle` folder and wonders whether the review process she built for managers in the spring needs anything more.

It needs one more step. A `/manager-review` skill made in Claude Cowork is built from the cycle documents that sit in the working folder: the framework, the rating definitions and the template. That is how the skill reflects the current cycle without her pasting the documents into the prompt. When she replaces those documents, she should ask Claude to update the skill. With the folder accessible in the Claude desktop app, Sunita tells Claude that the rating definitions have changed and asks it to update `/manager-review` from the new files.